Opening a site to a web tool at the environment level has a side effect in Claude Managed Agents: the sandbox where the agent's tools execute can then reach that site too. Both effects come from a single list, `allowed_hosts`. That list confines `web_search` and `web_fetch` when the environment's `networking` is `limited`, the only networking option that places a restriction on those two tools.